# Working with typed data in the Anthropic Python SDK

The Anthropic Python SDK describes both directions of a Claude API call with types. Nested request parameters are TypedDicts, the dictionary type from Python's `typing` module, while responses come back as Pydantic models. Because of this typing, an editor can offer auto-complete and show documentation as you write a call. VS Code users who want type errors flagged, so that bugs surface earlier, set `python.analysis.typeCheckingMode` to `basic`.

A response model can be turned into plain data with two helper methods. Calling `to_json()` produces a JSON string, and calling `to_dict()` produces a Python dictionary.

```python
from anthropic import Anthropic

client = Anthropic()

message = client.messages.create(
    model="claude-opus-5-6",
    max_tokens=1024,
    messages=[{"role": "user", "content": "Hello"}],
)

json_str = message.to_json()
data = message.to_dict()
```

One subtlety concerns the value `None`. A documented response field reads as `None` in two different situations: the API sent the field with a `null` value, or the API left the field out entirely. The attribute alone can't tell you which happened. The model's `model_fields_set` resolves the ambiguity, since a field that was missing from the response isn't in it:

```python
if message.stop_sequence is None:
    if "stop_sequence" not in message.model_fields_set:
        print("field was not in the response")
    else:
        print("field was null")
```

The first branch runs when `stop_sequence` was absent, and the second runs when it arrived as `null`.